An archived Claude Code session, meaning one hidden from the CLI session picker with `Ctrl+E`, also affects `claude --continue`, the command that reopens the most recent session in the current directory. With feature-flag fetching on, `claude --continue` skips the archived session until you bring it back or send it a message. Archiving gives the transcript no protection from deletion. Claude Code still removes the archived session's transcript under its retention sweep rules, the rules by which transcripts age out.